`ZoomVideoSdk` is the Dart class that a Flutter app instantiates to use the Zoom Video SDK, and its `initSdk` method initializes the SDK. In the Flutter setup guide of the Zoom plugin for Claude, `initSdk` is awaited and receives an `InitConfig` object with two fields set: `domain` is `'zoom.us'` and `enableLog` is `true`.

```dart
final zoom = ZoomVideoSdk();
await zoom.initSdk(InitConfig(
  domain: 'zoom.us',
  enableLog: true,
));
```